Facing a blank spreadsheet, a developer at a smart thermostat company needs a list of labels for incoming support messages before Claude can sort them. She wants a starting point.

Ticket routing with Claude depends on user intent categories, which name what the customer wants. Twelve example categories are:

- Technical issue
- Account management
- Product information
- User guidance
- Feedback
- Order-related
- Service request
- Security concerns
- Compliance and legal
- Emergency support
- Training and education
- Integration and API

Each one divides into subcategories. Account management includes password reset and billing inquiries. Technical issue includes hardware problem and software bug, and service request includes installation assistance. These are examples, so the thermostat developer can adapt them to her product. Defining them well is crucial for accurate classification with Claude.